**`DELETE /v1/messages/batches/{message_batch_id}`**

`DELETE /v1/messages/batches/{message_batch_id}` is the request in the Claude API's Message Batches API that deletes a Message Batch. The placeholder in the path is replaced with the ID of the batch to remove. One condition applies: the batch must have finished processing. A batch that is still in progress cannot be deleted as it stands and has to be canceled first. The endpoint appears in the beta API reference under the name Delete a Message Batch.